**Reusing request bodies in a batch: a field that gets everything rejected**

A team copies request bodies from its live Claude API traffic into a batch, and the submission fails with a 400 `invalid_request_error`. The message starts with `requests[{index}] (custom_id='{custom_id}'):` and goes on to say that a parameter "is not supported for batch requests." One copied body is enough to cause this, since the API turns down the whole batch rather than the single request. The parameter named in the message is `fallbacks`, the field for server-side fallback (beta `server-side-fallback-2026-07-01`), which retries refusals on another model but doesn't apply to batches.